**My understanding is that the Adversity Preparation phase of the Bio-Research plugin's problem-selection workflow has you study how other people's projects recovered from failure. Have I got that right, and what comes out of it?**

That's correct. Adversity Preparation (Skill 6) in the scientific-problem-selection skill includes Literature Integration Point 5, which looks for historical examples of productive pivots, ways that others capitalized on adversity, and second-generation projects that emerged from failures. The phase then delivers four things: an anticipated crisis catalog, upgrade strategies for each crisis in it, a project ensemble map covering your family of related projects, and resilience rituals and protocols.